**Who do I ask to get ZDR turned on for Claude?**

That depends on the platform you use to reach Claude. If you are on the Claude API, send your zero data retention (ZDR) request to the Anthropic sales team at `https://claude.com/contact-sales`. Customers of Claude Platform on AWS or Claude Models on Google Cloud (Anthropic managed) should go to their Anthropic account representative.

Claude in Microsoft Foundry has separate guidance on Legacy ZDR, which also explains where ZDR is enabled there. On Amazon Bedrock and Claude Models on Google Cloud (Google managed), the cloud provider is the data processor, so consult that provider's documentation for equivalent controls.